The Brevo listing in the Claude marketplace sets two limits on what Claude does through the Brevo connection. In its words, "Claude will never send or schedule email campaigns, and will never delete anything on your behalf." Claude can draft email campaigns through the plugin, but those drafts are saved to the user's Brevo account for the user to review before sending.